A finance manager is tired of copying tables out of her spreadsheet into a chat window and pasting the answers back. Before proposing a different tool, she wants to hear from a company whose staff have used an assistant that works in the spreadsheet directly.

Anthropic's announcement of Claude for Microsoft 365 includes a customer quote about ServiceNow on that point: "Claude for M365 is being rapidly adopted by ServiceNow. Claude does the work in Excel itself, instead of asking us to move content between tools, driving step change in productivity." M365 is short for Microsoft 365. The productivity claim is the customer's own account, and the reason the customer gives matches the manager's complaint: the work happens inside Excel, with no moving of content between tools.